Two numbers disagree for the team behind a crossword-clue generator built on Claude. Their test report shows modest token spend per run, yet they can see that the runner makes more model calls than it has test cases. The runner repeats any case that fails and records token counts only for the final try.

That gap undermines hill-climbing, the `/claude-api hillclimb` process of improving an app round by round against a fixed eval, where the goal is often lower cost while quality holds. Retry attempts made by the runner should show up in the eval's cost accounting instead of being silently absorbed. The fix is to record the `usage` (input, output and cache token counts) of every attempt and include all of them in the cost figure. Otherwise a prompt that triggers many retries can look cheaper than it is.